**Wrong ID, retired rule or no permission?**

Reviving a year-old subtitle generator for a film festival, a contractor reuses the `fdrl_...` value found in its deployment file. The Claude API login fails with `401 authentication_error`, and he wants the response to say whether the ID is mistyped or just not his to use.

It will not say. That value is the `federation_rule_id`, which names the rule that Workload Identity Federation evaluates when exchanging a JWT for an Anthropic token. One error covers three cases: the ID does not exist, the rule is archived, or the JWT is not authorized for the rule. Merging them prevents enumeration, meaning a caller cannot use responses to discover which rule IDs are real.

He should open the Claude Console, confirm that the ID matches a rule there, and check that the rule has not been archived.